A migration eval shows the current Claude model beating its intended successor, and the successor loses points wherever its style differs. Before accepting that result, check who produced the gold answers. If they came from the current model, the incumbent was bound to look best, since the eval measures resemblance to its outputs and not correctness. This is the worst case of a general problem: reference-match scoring applied to expected outputs that a model generated.